**Handover note: the weekly Claude Tag rule check**

You're taking over the Monday review of network rules in our Claude Tag Bundles. We make changes in claude.ai and with the Claude Tag API, which is in beta and limited to Claude Enterprise organizations. The Activity Feed captures both, provided that the Compliance API is on; changes made while it's off are not recorded.

**Start with the events.** Collect the week's `ccr_agent_proxy_rule_created` and `ccr_agent_proxy_rule_updated` events. A proxy rule is a domain entry or the hosts and paths that get a Bundle credential.

**Group them by `rule_id`.** That field ties successive events together. For each update, the baseline is the event just before it with the same `rule_id`, which may be older than this week.

**Compare these fields:**

- `hosts`, the entry's hosts
- `ports` and `methods`, which are empty when the entry matches all of them
- `hosts_truncated` and `ports_truncated`, which are `true` when a long list was cut
- `path_pattern_count`, the number of path patterns
- `action`, the kind of entry

If the organization ever uses a customer-managed encryption key, or can't be checked for one, fields such as `hosts` and `methods` are empty regardless of the change, and this comparison tells you little.

**Get path text elsewhere.** Comparing events won't reveal an edit to the wording of a path pattern or path prefix. Use the place that matches the rule:

| Rule | Where the current text is |
| --- | --- |
| Domain entry | Read the domain entry |
| Bundle credential | Read the credential |
| Read-only credential | Only in claude.ai |

When two consecutive events seem to agree on every field, check the path text before you record the update as having no effect.